**Q: While setting up Claude for Government I saw a "Connect single sign-on" step, but now I can't find it among the tenant Readiness checks. Did it disappear because it doesn't matter?**

It still matters. **Connect single sign-on** is displayed in just one place, the Finish step of the tenant setup wizard, so its absence elsewhere tells you nothing about whether you've done it. As long as single sign-on isn't connected, the only people able to sign in are Primary Owners and tenant administrators, and they do so with an emailed link. To connect it, go to **Single sign-on** in the tenant admin portal.